**The memory tool's basic cycle in a first code review session**

Claude's memory tool (`memory_20250818`) lets Claude write what it learns into files under a `/memories` directory. The Claude Cookbook tutorial "Memory & context management with Claude Sonnet 4.6", published May 22, 2025, demonstrated the tool's basic cycle in its first Python code review session. Claude Sonnet 4.6 checked its memory, which was empty on that first run. It then identified a race condition in a multi-threaded web scraper, where multiple threads modified `self.results` and `self.failed_urls` without synchronization. Finally, it stored the concurrency pattern in memory for future reference.